A budget analyst messages Tom, who owns the office's Claude for Government organization: "I think I'm about to get cut off this week. How close am I?" Tom opens the Analytics page, scrolls through requests, tokens, and top users, and finds nothing that answers her.

He is on the wrong page. The Analytics page reports organization usage over time, but it does not show how close each user is to their 5-hour and 7-day limits. That information is in the **Usage** bars on the **Users** page, so Tom should look for the analyst there.

A second request in his queue comes from an operations engineer who wants usage records flowing into the office's own collector. The Analytics page does not handle that either. Sending usage records to an organization's own collector is covered under Compliance and telemetry.